Impel's dealer roleplay agent, the automotive AI company's practice tool for customer-facing reps, took about 3 weeks to build with Claude. Britt DeJohn, Impel's SVP of Operations, said in Anthropic's case study that "Standing it up with Claude was the easy part." By comparison, Impel spent 1 to 2 months aligning its go-to-market leaders on scenarios and rubrics for the agent.